**A customer we've billed for weeks now shows as Unlinked in the Claude Console. Can I find out what happened?**

Yes, look at the connection status. With linked billing in the Claude Platform OAuth beta, a profile marked **Unlinked** on your User profiles page has a connection that ended, meaning the record that tied the customer's Claude organization to that profile. The status reads `disconnected`, and its `last_revoked_reason.type` field gives the reason.

Requests billed to that profile get 403 `user_profile_billing_not_authorized` until the customer links again. Before then, the only party a request can bill is you, using `bill_to: "self"` in `billing_policy` and your operator service account, provided that Anthropic hasn't limited your organization to billing customers.